Zero results for a Slack workspace ID and channel ID leave nothing to send a settings update to, since updates for Claude in a channel go to an `slch_` ID. Setting up the channel assigns that ID. Organizations on a Slack Enterprise Grid have one check to make beforehand, which is looking for the channel under the Grid's ID. This order applies to channel lookups in the Claude Tag API (beta; Claude Enterprise organizations only).